Keeping Claude's reasoning out of sight is not a reason to remove the reasoning itself. A chat interface on the Messages API that should show end users only final answers would lose quality on tasks with several steps if it turned thinking off. When hiding the thinking text is the whole goal, the developer leaves thinking on and gives the thinking configuration's `display` field the value `"omitted"`.